**Are there sessions in Claude Desktop on 3P where Claude Code never auto-updates plugins?**

Yes. In Claude Desktop on third-party (3P), Claude Code makes no automatic plugin updates in:

* Tasks
* Chat conversations
* Any Code session when `inferenceGatewayAuthScheme` is `x-api-key`
* Code sessions on an SSH host or in WSL before Claude Desktop 20.3155.0, or before 19.39161.0 if you use the Enterprise Admin Console
* Code sessions started by your organization's launcher, provided that it passes on the environment variables it receives

For the Code sessions on this list, "never" is too strong: setting `FORCE_AUTOUPDATE_PLUGINS` enables the updates in them as well.